**The `skills-dir` source**

In Claude Code managed settings, `skills-dir` stands for plugins loaded from your `~/.claude/skills/` directory. When it isn't permitted, `claude plugin init` or `claude plugin enable` stops with `Plugins from ~/.claude/skills/ are blocked by your organization's managed settings`. The administrator fixes this by adding the entry below to the `strictKnownMarketplaces` allowlist or removing it from the `blockedMarketplaces` blocklist:

```json
{"source":"skills-dir"}
```